**Did the test call get through?**

Success for a test tool call over a Claude Enterprise MCP tunnel looks like `200` or `202` logged when the request was made. A `401` that predates sign-in is ordinary. Anything else for that call, or the absence of a line, sends you to trace the failure point; with `404`, one possible cause is an incorrect path in the connector URL. All of these codes are your MCP server's response, reported in the `status` field of the `mcp-proxy` log's `request completed` line. Research preview tunnels qualify only from release 3.0.0.